Which lifecycle dates govern a Claude model deployed on Microsoft Foundry? There are two places to look. The dates that Anthropic publishes on its Model deprecations page hold for Foundry too, and the page defines what terms like Retired and Deprecated mean. A model may also have a Foundry-specific date, and in that case the date is given under Deprecation history.